Consumer lead responses and test drive appointments both more than doubled at an automotive technology provider that brought Claude into its dealer communications, Anthropic's customer case study reports. The gains came through a customer relationship management platform in which Claude writes personalized messages from dealers to consumers. That platform is VinSolutions CRM, and the company reporting the result is Cox Automotive.